**What Claude Code and the Claude app do with an MCP server's contents**

Claude Code and the Claude app can each connect to an MCP server and request a list of everything it offers. The server's tools, which take actions and fetch data, are passed to Claude. A person can ask Claude to use one of them but cannot run a tool directly like a command. Resources (data such as documents) and prompts (saved messages) appear in menus instead, where the person attaches a resource to a message or sends a prompt without typing it out.